**Q: We've been through audits before and already have a control matrix and a checklist. Are they any use to Claude Cowork, or does it start from scratch?**

They are useful, so put them in the audit folder. If you have a control matrix, an audit checklist, or a framework mapping, include it alongside the policies, contracts, and evidence that you give Claude access to in the Claude desktop app. Claude Cowork uses your existing framework as a guide, which helps it categorize documents more accurately. Any one of the three kinds of document is worth adding. Your prompt should still state the audit scope or control framework that the documents are being organized against.